A startup resells access to Claude through its own gateway, and a logistics company has just signed up to buy that access. The startup worries that if this one buyer misbehaves, a ban could land on its whole organization.

Claude Platform handles this with user profiles, records that let Anthropic tell each end customer's API traffic apart, so a restriction or ban can apply to one profile. In the Python SDK, the startup creates one for the logistics company:

```python
client = anthropic.Anthropic()

profile = client.user_profiles.create(
    access_type="passthrough",
    external_user_details={"reference_id": "cust-8f2a1c", "country": "US"},
)

print(profile.id)
```

`profile.id` holds the new opaque ID, which starts with `uprof_`. Because this company buys API access, `access_type` must be `passthrough`. For a customer who simply uses the startup's product, the call leaves `access_type` out and gets the default, `application`.